**Removing a user from an RBAC Group in the Claude API**

The Claude API lets a Claude Enterprise organization manage RBAC Groups, where RBAC stands for role-based access control and a group's members are Users. One operation in this set is Remove RBAC Group Member, which takes a single User out of a single group. It is an HTTP `DELETE` request to this path:

```
DELETE /v1/organizations/rbac_groups/{rbac_group_id}/members/{user_id}
```

The two placeholders in the path are the endpoint's path parameters, and both are strings. The first, `rbac_group_id`, is the ID of the RBAC Group. The second, `user_id`, is the ID of the User who should leave that group. Read from left to right, the URL names the group, then its members, then the one member to delete.

Two conditions limit where the operation applies. The first concerns the organization: the RBAC Groups API as a whole, this endpoint included, is offered only to Claude Enterprise organizations. An organization outside Claude Enterprise does not have it.

The second concerns how the group came to exist. Some groups are provisioned by an identity provider, and those have the source type `"scim"`. The API cannot modify the membership of a group of that kind. A correctly formed `DELETE` request with a valid group ID and a valid user ID is therefore still not a way to take someone out of a `"scim"` group. Remove RBAC Group Member is meant for groups whose source type is something other than `"scim"`.